**Is the new model better at your work?**

Public scores reveal little about how a newly released model will handle a particular scientist's tasks, and releases are frequent. A personal benchmark, meaning a repeatable test built from tasks you care about, can answer the question in minutes. It pairs with a decision made ahead of time about how you will act once a model does improve. Claude Academy's beta course AI Fluency for Scientists recommends this approach under the title "Set benchmarks for the progress that matters to you."